**I use the capture-and-resume approach for every interrupted Claude stream, so I assume it's fine for my structured outputs requests too. Right?**

That's the case where it doesn't apply. Capture-and-resume means saving the partial response and asking the model to continue from it in a new request. A Messages API stream that uses structured outputs or strict tools is the exception. When such a stream is interrupted, don't continue from the partial output. Throw it away and send the request again.

In practice your error handler needs a branch. Requests with structured outputs or strict tools get resent with the partial output discarded, and the continuation path is for your other streams.